**Q: We have a planned database upgrade on Saturday. Is a maintenance window the PagerDuty feature that stops incidents from opening on that service while we work?**

Yes. The pagerduty-api skill in Anthropic's claude-tag-plugins repository describes a maintenance window as suppressing incident creation for a service over a window of time. Create one with `POST /maintenance_windows`:

```json
{"maintenance_window":{
  "type":"maintenance_window",
  "start_time":"<start>",
  "end_time":"<end>",
  "description":"<description>",
  "services":[{"id":"<service id>","type":"service_reference"}]
}}
```

The affected services are listed in `services` as `service_reference` objects. If the upgrade plan changes, `GET`, `PUT` and `DELETE` on `/maintenance_windows/{id}` let you read, update or remove that window.